**Q: I'm reading the sample report in the Claude Cookbook "Tool evaluation" notebook and the compound interest answer looks right to me, yet it has a ❌. Did the model botch the math?**

The math was fine, and the formatting caused the miss. In that sample report (September 10, 2025, with the notebook's model set to `claude-sonnet-4-6`), the task asked for the final amount on $10,000 at 5% compounded monthly for 3 years. The ground truth, meaning the expected answer, was `11614.72`. The agent responded `$11,614.72`, adding a dollar sign and a thousands comma, and the task was marked incorrect. This happened even though the notebook's system prompt says, "For numeric responses, provide just the number." Compare the Ground Truth Response and Actual Response lines before blaming a tool, because a numerically right answer can fail on format.